A developer at a consulting firm keeps an inventory of client-project channels where Claude works. Manual edits are locked, yet a finished project's channel has vanished from Claude's configuration.

Claude Tag read-only mode leaves one direct route to that result: deleting a channel in Slack is allowed, and the deletion also removes the channel from Claude Tag. Someone cleaning up Slack could have done exactly that.

Other channel edits are tighter while the mode is on. Setting a channel up in claude.ai's administrative settings is refused. Removing a channel from Claude Tag is refused too, unless the channel has a setting that stops the API from removing it, in which case manual removal is permitted. The inventory should account for both kinds of removal. The API here is the Claude Tag API, in beta and available to Claude Enterprise organizations only.